An analyst at a property management firm is designing a database table to hold a record of each agent run. Until now she has stored whole responses as text blobs, and she wants proper columns.

Her records are Managed Agents sessions, which the Claude API returns from the beta Get Session endpoint, `GET /v1/sessions/{session_id}`. The example 200 response is an object with `type: "session"` and these other top-level fields:

- Identifiers: `id` (such as `sesn_011CZkZAtmR3yMPDzynEDxu7`), `environment_id` (such as `env_...`), `vault_ids` (an array of values such as `vlt_...`) and `deployment_id`
- Timestamps: `created_at`, `updated_at` and `archived_at`
- State and labels: `status` (such as `"idle"`), `title` and `metadata`
- Nested data: `agent`, `async_tools`, `outcome_evaluations`, `resources`, `stats` and `usage`
- `budget`

Both `archived_at` and `budget` are `null` in the example, so her columns for them should accept empty values.